# Self-test: true or false on customer-owned storage

The statements below concern customer-owned storage on Google Cloud Storage, a feature of Enterprise Frontier Safeguards, which is in beta. An External Storage is the Admin API's record of a bucket in your own cloud account. Decide on each before reading the answer.

**1. The activate request must repeat the bucket's region and project number.**
False. The request has no body, and the Python SDK call takes just the record's ID:

```python
client = anthropic.Anthropic()

storage = client.beta.organization.external_storage.activate(
    "estrg_01SDCCSbTxrXDpWc1phhtcfK"
)
print(f"status: {storage.status.type}")
```

**2. If Anthropic's checks all pass, that code prints `status: active`.**
False. A fully passing activation sets the status to `available`.

**3. Creating the bucket in another region moves model inference there.**
False. The region governs where your cloud provider stores the bucket's objects. Neither the location of model inference nor the place where Anthropic processes your data changes with it.

**4. Every 400 error from activation includes `error.details.error_code`.**
False. A refused region, project number or bucket name produces a 400 without that field, and the instructions are in the error's `message`.

**5. An organization policy can block deleting a record.**
True. While your organization's policy lists the bucket, the delete fails with `external_storage_in_workspace_policy` in `error.details.error_code`.

**6. To clear the error in statement 5, you keep resending the delete.**
False. Take the bucket out of the policy in the Claude Console first. After that, send the delete request again.